Owners' manuals for a vintage tractor restoration forum sit on disk with tidy names, and some are huge. The Ruby importer calls `File.read` on each one and passes the resulting contents to the Claude API. The developer wants the file name to travel with the upload and dislikes loading whole manuals into memory.

A `Pathname`, Ruby's object for a filesystem path, suits both goals. In the Anthropic Ruby SDK, `anthropic.files.upload` takes one when the aim is to send the file name, to avoid paging a large file into memory, or both.

```ruby
require "pathname"

anthropic = Anthropic::Client.new
file_metadata = anthropic.files.upload(file: Pathname("/path/to/file"))
puts(file_metadata.id)
```

The call returns metadata whose `id` the importer can record. If the upload ever needs a chosen name or an explicit content type, `Anthropic::FilePart` provides that control.